An IT trainer at a university is preparing a one-page handout for the admissions staff, who are about to use their Adobe journey data inside Claude. He needs to say how many tools are involved and find a tidy way to group them.

The Adobe Customer Journey Analytics plugin for Claude lists 24 tools on its marketplace page, claude.com/marketplace/plugins/adobe-cja. Every name starts with one of six prefixes, which gives him his headings:

- `describe_`: seven tools, such as `describe_Metric`
- `find_`: eight tools, such as `find_DataViews`
- `run_`: one tool, `run_Report`
- `search_`: one tool, `search_Dimension_Items`
- `list_`: three tools, such as `list_SimilarTo`
- `upsert_`: four tools, such as `upsert_Project`

The six groups add up to 24. He should copy names exactly, because their style varies: `describe_Calculated_Metric` has an underscore where `upsert_CalculatedMetric` has none.